**Q: I've got a Dart class that talks to an API and a database, and I'd like to unit test it with stand-ins for those services. What in Claude's Dart and Flutter plugin covers that?**

The skill for this is dart-generate-test-mocks. Included in the Dart and Flutter plugin for Claude, it defines and generates mock objects, the stand-ins for external dependencies in a test. It relies on two tools, `package:mockito` and `build_runner`. Its intended use is unit testing classes that depend on complex external services like APIs or databases, so a class that calls both an API and a database is the kind of case that dart-generate-test-mocks is meant for.